Claude Academy's AI Capabilities and Limitations course describes fluent AI use as a matter of understanding rather than memorization. According to the course, a fluent user does not try to learn every failure mode by heart. That user carries a small, clear mental model of the machine. When something goes wrong, the model lets the user recognize which kind of wrong it is and pick a response that fits that kind of problem.